**Glossary for the Enterprise Frontier Safeguards application**

These terms recur when a company applies for Enterprise Frontier Safeguards (EFS), a beta program.

**Verification Portal.** This is Anthropic's site for applying to programs. It takes EFS applications for Claude Platform, Claude Platform on AWS, and Claude Models on Google Cloud (Anthropic managed). Applicants are established organizations that public records let Anthropic verify, and review can last several weeks.

**Enterprise Data Controls.** On Claude Platform, the EFS application covers these too.

**Covered Models.** These are the models that require data retention. Where an organization on Claude Platform already has Legacy zero data retention (Legacy ZDR), its application extends to a data retention exemption for them.

**Promptable offering.** A product built on Claude earns this label when people outside the company prompt the model and receive open-ended responses. Having outside users does not bar a company from applying, but the label decides coverage. The application covers internal use, and it covers a product that isn't a promptable offering, for which EFS is set up with one user profile for the whole application. A promptable offering falls outside it. Each customer then applies for EFS or for Legacy ZDR, unless Anthropic allows the company to check eligibility itself.

**Protected health information (PHI).** On the three platforms that apply through the portal, accepting the terms opens EFS only to organizations that don't process PHI.

**Business Associate Agreement (BAA).** Holding one with Anthropic leaves the PHI limit in place. With a BAA, EFS is not currently available on Amazon Bedrock or on Claude Models on Google Cloud (Google managed).